**Fail open or fail closed when the verdict server is down**

When an AI security server can't be reached or answers too late, a Claude Enterprise organization using Inference hooks has two policies to pick from. To halt inference in the absence of a verdict (fail closed), select **Block the request**. To keep requests flowing to the model uninspected (fail open), select **Allow the request**. **Shadow mode** appears in the same list, but it exists for rollout and isn't a policy for failures. The dropdown holding all three is **Mode**, found under **Failure handling**.